# Questions and answers: Claude in Slack, Cowork and cloud sessions in the 2.1.299 release

The Claude Code 2.1.299 release of October 14, 2026 included changes outside the terminal. Claude Tag is the label under which changes to Claude in Slack were listed.

**Can Claude in Slack remove a canvas?**
It gained the ability to delete a canvas that it had created in a channel, when someone asked it to.

**What happens when Claude in Slack gets a message wrong?**
It began editing the message in place and adding a short "Edited" note. Earlier it struck through the old text.

**Why did Claude join a large Slack channel without saying hello?**
For channels with more than 100 members, Claude in Slack was changed to join quietly and post no intro message.

**Can a `PermissionRequest` hook approve a shell command in a Cowork cloud session?**
Not in auto mode. The release took away the hook's ability to approve shell commands or subagents in that mode, and those prompts waited or were denied.

**What does Claude in Chrome do in a Cowork cloud session when an action is flagged?**
Outside auto mode, an action on an approved site that the safety classifier flagged began prompting the user, where it used to be refused. The exception was sessions where managed settings applied.

**What becomes of routines when their self-hosted environment is deleted?**
Cloud sessions began turning them off immediately and showing the reason on each routine. Previously their runs were left to fail.